A newsroom developer started a Claude Managed Agents session and got back an ID and a status, but no answer. She wants editors to watch the agent's steps and replies appear as they happen.

The session reports its activity as a stream of events, which she reads with the Python SDK (`BETAS` is her list of beta names):

```python
with client.beta.sessions.events.stream(session.id, betas=BETAS) as events:
    for event in events:
        if event.type == "agent.tool_use":
            print(event.name, event.input)
        elif event.type == "agent.message":
            print("".join(b.text for b in event.content if b.type == "text"))
        elif event.type == "session.status_idle":
            break
```

Event types include `agent.tool_use`, for a tool such as bash, with a name and input, and `agent.message`, whose content blocks hold text. An `agent.custom_tool_use` event is a call to a tool she defined herself and has an id, name and input. When `session.status_idle` arrives, its `stop_reason` tells her whether the agent is waiting on such a tool.